**Q: Is Claude Tag part of our Claude Platform organization? I expected to find it next to our workspaces and API usage in the Claude Console.**

No. Claude Tag is a claude.ai product. It has no relationship to the Claude Console, and it isn't tied to Claude Platform organizations, workspaces or API usage, so the Console is the wrong place to look for it.

To manage Claude Tag in Slack from code, use the Claude Tag API. That API is in beta, and only Claude Enterprise organizations can use it. It doesn't replace the claude.ai settings entirely: certain tasks, such as connecting a Slack workspace or managing Claude Tag spend limits, are still done in claude.ai.